The audit trail in Claude for Government records a tenant administrator's own identity as the actor when that administrator makes changes while acting as an organization in the organization admin portal. The changes themselves all apply to the organization being acted as. So the effect lands on the chosen organization, while the record names the tenant administrator who made the change.